**The Cowork files folder and connected folders aren't cleaned up**

The Cowork files folder, `~/Claude` by default, holds artifacts, scheduled tasks, and project files for Cowork (local mode) in Claude Desktop. Claude Desktop doesn't delete it automatically, even when the organization has the HIPAA configuration applied. Folders that a member connects to a task are also left alone. They contain the member's own files, including any that Claude created or changed there.